**How to Write the Main Instructions in a SKILL.md File**

A SKILL.md file holds a Claude skill, and its main instructions tell Claude how to execute the task. These steps follow Anthropic's November 19, 2025 guide to creating Skills.

1. **Settle the requirements first.** Decide what specific task the skill accomplishes, what should trigger it, what success looks like, and which edge cases or limitations apply. A goal such as "Extract financial data from PDFs and format as CSV" is stronger than "Help with my finance stuff," since it fixes the input format, the operation and the expected output.

2. **Lay out a clear hierarchy.** The guide's order is overview, prerequisites, execution steps, examples, error handling and limitations.

3. **Make the text structured, scannable and actionable.** Use markdown headers, put options in bullet points, and put examples in code blocks.

4. **Divide complex workflows into discrete phases.** Each phase should have clear inputs and outputs.

5. **Show correct usage and state the limits.** Include concrete examples, and specify what the skill cannot do in order to prevent misuse and manage expectations.

6. **Write the success criteria into the instructions.** Telling Claude what good output looks like lets it self-check. A skill that produces financial reports would specify required sections, formatting standards, validation checks and quality thresholds.

7. **Add supporting material where it helps.** The guide notes that a SKILL.md file can also include additional reference files and assets that give more clarity about what the agent should do once the skill is triggered.